A Rubyist who likes pattern matching is picking the tool calls out of a reply's content in a strictly typed script that uses the Anthropic Ruby SDK. Her `case … in` statement fails the type check. According to the anthropic-sdk-ruby CLAUDE.md, Sorbet never narrows a type through `case … in`, and in a file marked `typed: strong` it rejects the construct outright as an untyped branch. Narrowing here means letting the checker learn which specific class a value has.

Three forms do narrow in Sorbet-checked code: `case … when Klass`, `grep` with a class, and `is_a?`.

```ruby
content.grep(Anthropic::Models::ToolUseBlock)

case block
when Anthropic::Models::ToolUseBlock
  puts(block)
end

puts(block) if block.is_a?(Anthropic::Models::ToolUseBlock)
```

The repository's client and streaming examples use the `typed: strong` sigil, so `case … in` is rejected in those files.